A monitoring script for the Claude API might see token figures that belong to a single workspace once that workspace has gone over its per-minute token limit. In an organization where workspace limits do not apply, the same script would see total tokens remaining, the sum of input and output tokens. Both readings come from one rule, which is to display the most restrictive limit now in effect. The headers that follow this rule are the `anthropic-ratelimit-tokens-*` group.